**Finding the error code after a failed group member removal**

Code that removes a User from an RBAC Group through the Claude API should handle two kinds of failure: the general HTTP errors that any method can return, and codes specific to this call. For the beta Remove RBAC Group Member endpoint (`DELETE /v1/organizations/rbac_groups/{rbac_group_id}/members/{user_id}`), a specific code such as `sandbox_egress_restricted` sits in the response body as the value of `error.details.error_code`. Only Claude Enterprise organizations have this endpoint, and it cannot alter membership of `"scim"` groups, which an identity provider provisions.